**Listing error cases for image uploads to the Claude API. When does "too large" fail, and when is it silently handled?**

There are four cases:

- **Default:** an image above the model's resolution limits but within the API's request limits is resized, and the request proceeds.
- **Opted in to the error:** an image block carrying the field below is rejected with a 400 `invalid_request_error` if it would be resized.
- **Beyond the request limits**, such as 8,000 px on the longest side: the request fails with a validation error, whatever that field says.
- **Computer use and browser use toolsets:** a screenshot or zoom image returned in a `tool_result` that exceeds the model's limits gets a validation error and is not resized.

```json
{
  "type": "image",
  "source": { "type": "base64", "media_type": "image/png", "data": "..." },
  "transformations": { "oversized_image": "error" }
}
```